**Runbook: a Claude Enterprise CMEK key has been revoked or can't be used**

This runbook is for administrators of a Claude Enterprise organization that uses a customer-managed encryption key (CMEK), meaning a key that the organization controls and that encrypts much of its Claude data.

**Step 1. Read the Compliance API's response correctly.** Local session transcripts, which come from sessions on users' machines, are encrypted with your key. While the key is unusable, the messages endpoint answers with 503 Service Unavailable in place of transcript content. Session metadata is still listed, so seeing a session in a list doesn't show that the key works.

**Step 2. Account for older data.** Anything written before your key took effect is encrypted with Anthropic's key. The same holds for search indexes from that period: indexed content stays under Anthropic's key until it's updated or deleted, and revocation doesn't lock it. A key takes effect up to a day after it's added.

**Step 3. Note two further categories outside the key.** Some searches send the typed terms in the request URL, so those terms might be recorded in logs that your key doesn't cover. Anthropic can also preserve specific records in three narrow cases, and those records sit under Anthropic's key.

**Step 4. Check which features store data under Anthropic's key.** Having CMEK doesn't remove these features from the organization. They stay available, and the one exception is the standalone Claude Design app, which is retired. You can turn off some of them, though not all, in **Settings**.